**Preparing Postgres for Agent SDK transcripts**

Postgres needs a connection pool and a table before it can hold session transcripts from the Claude Agent SDK for TypeScript. The pool comes from `pg`, for example with `process.env.DATABASE_URL` as its connection string. The table comes from an idempotent `CREATE TABLE IF NOT EXISTS`, which the reference adapter `PostgresSessionStore` exposes as `ensureSchema()`. That call precedes `query()`:

```typescript
const pool = new Pool({ connectionString: process.env.DATABASE_URL })
const store = new PostgresSessionStore({ pool })
await store.ensureSchema()

query({ prompt: 'Hello!', options: { sessionStore: store } })
```

This adapter is example code without an npm release or production maintenance.